**Is passing an approval function enough to make a desktop agent safe?**

It covers one step out of five. Isolating the desktop, keeping terminals and launchers away, refusing input the desktop shouldn't honor, and distrusting screen content all fall to your driver code and your deployment. The computer use tool's security considerations apply on top of these. What the Claude Python and TypeScript SDKs do apply, in their beta computer toolset, is the gating of actions with real effects, and they do it through the callable you provide as `confirm`.